**Why an older Claude model goes away**

A freelance translator has relied on one Claude model for months and reads that it will stop being offered. She wonders whether something went wrong with it, and why Anthropic cannot leave it running next to the newer models.

What she is seeing is a model deprecation: Anthropic announces it first, and the model's retirement comes afterwards. Anthropic treats both deprecations and retirements as routine parts of the Claude model lifecycle. The company says it would like to keep past models publicly available while it continues to advance safety and capabilities, but two things do not currently allow that: maintenance overhead and capacity constraints.

For the translator, the practical response is to begin trying newer Claude models on her usual translation prompts right away, so that she has chosen an alternative before the retirement takes effect.